**Text and image moderation with Claude**

Multimodal support in Claude covers two kinds of content: text and images. Claude can analyze and interpret both, which makes it a versatile tool for comprehensive content moderation in environments where different media types need to be evaluated together. A requirement for multimodal support is one of the key indicators for using Claude rather than a traditional machine learning or rules-based moderation approach.